Bjorn maintains accounting software on a Windows server that runs a third-party SSH product. He often works from a train, and whenever his signal cuts out, the work that Claude was doing on the server stops with it.

The SSH server software explains this. In a Claude Desktop SSH remote session, the Claude Code engine runs on the host. On Windows hosts, the SSH server to use is Microsoft's OpenSSH Server, because with other SSH servers the engine doesn't survive a dropped connection. Bjorn should ask the server's administrator to set up Microsoft's OpenSSH Server on that host, and then connect Claude Desktop through it instead of the third-party product.